**Does Anthropic upgrade my agents when a model is retired?**

*It's a managed service, so I expect my agents get rolled forward to a newer Claude model automatically. Is there anything for me to do?*

There is. Claude Managed Agents (beta) doesn't move agents to a newer model, so the migration is yours to finish before the retirement date shown on the Model deprecations page. Four things need attention:

1. **Agents:** update any that use the model as their own model or as their advisor (a second model the agent consults).
2. **Agent lists:** update agents that list another agent, so they reference its new version.
3. **Existing sessions:** create new ones with the updated agent, since a session can't change its model.
4. **Scheduled deployments:** move them to the new agent version.